**Keeping native SDK header dependencies out of consuming C# projects**

Complex dependencies are common in native SDK headers, according to the Zoom plugin's Video SDK Windows UI guide in Anthropic's knowledge-work-plugins repository. To stop them leaking and causing compile errors in the C# projects that consume a C++/CLI wrapper, the wrapper's `.h` file declares `void*` members such as `m_pNativeSDK` and `m_pNativeSession`. Only the `.cpp` file includes native headers and restores the real types:

```cpp
bool ManagedWrapper::JoinSession() {
    INativeSDK* sdk = static_cast<INativeSDK*>(m_pNativeSDK);
    INativeSession* session = sdk->joinSession(...);
    m_pNativeSession = static_cast<void*>(session);
    return session != nullptr;
}
```

The guide names this technique Pattern 2: Opaque void* Pointers.